**Where `us.anthropic.` comes from in Bedrock model IDs**

An agent that names `claude-opus-5-6` on a self-hosted Claude Managed Agents server reaches Amazon Bedrock as `us.anthropic.claude-opus-5-6` by default. The server adds `us.anthropic.` in front, and the result names a cross-region inference profile. To switch to another family of profiles, such as `global.anthropic.`, set `inference.model_id_prefix`. To map one model only, add an entry like `claude-opus-5-6: us.anthropic.claude-opus-5-6` under `inference.model_id_overrides`.